Resumable Messages, the beta that lets a single assistant turn run across several Messages API requests, cover eleven models on Amazon Bedrock (bedrock-runtime): Claude Fable 5.2, Claude Mythos 5.2, Claude Fable 5.1, Claude Mythos 5.1, Claude Fable 5, Claude Opus 5.5, Claude Opus 5, Claude Opus 4.8, Claude Sonnet 5.5, Claude Sonnet 5 and Claude Haiku 5.5. Two restrictions come with this offering. Requests must go through InvokeModel, since Converse isn't supported, and the feature is absent from AWS GovCloud.